An outsourced bookkeeper takes on a crypto client whose ledger has just one account for all digital holdings, named "Inventory Asset". The quickest route would be to point every coin at it. The tres-erp-rule-suggestions skill of the TRES Finance plugin for Claude Code instructs against doing that quietly.

The instruction applies in by_asset mode, where inventory rules are conditioned on `asset_class`. If the chart of accounts (CoA) has only a generic inventory account and no per-asset accounts, the skill tells Claude to flag this to the user and to recommend creating per-asset inventory accounts for significant assets. Its wording is: "Do NOT silently map everything to a single catch-all." So the bookkeeper should expect the gap to be raised with her, along with the suggestion to add accounts for the client's significant assets.